**When an npm-sourced plugin won't install and you don't own the catalog**

Some Claude Code plugin failures can't be repaired from the installing machine. If you only use a marketplace (a catalog of plugins) and one of its `npm` entries has an unacceptable `package` value, your step is to report the error text to whoever owns that marketplace. The owner then corrects `package` or moves the entry to a `github`, `url`, or `git-subdir` source. You can recognize this case by the sentence `An npm plugin source must name a registry package`.